**My plan: page on `external_key.failed`, auto-resolve on `external_key.recovered`, and skip other monitoring. Any holes?**

Two. First, these events from Claude API organization webhooks (beta) shouldn't be your only signal about a customer-managed encryption key (CMEK), because either can be missed. Add alerts on the three Messages API errors, `cmek_key_disabled`, `cmek_key_network_blocked`, and `cmek_key_unreachable`, and catch up on missed events at a regular interval.

Second, `external_key.recovered` might never arrive, which would leave your incident open. After a fix, confirm it yourself: call `POST /v1/organizations/external_keys/{external_key_id}/validate` again, then repeat a Messages API request in each workspace that uses the key.